In its decision framework, the choose-zoom-approach skill of the partner-built Zoom plugin for Claude names the Zoom REST API (`rest-api`) as the primary surface for four kinds of work: deterministic backend automation, account management, reporting and scheduled jobs. Delivering events to a backend is a separate problem type in that framework, and for it the skill names Webhooks (`webhooks`) or WebSockets (`websockets`).